Before approving a new tool for his team, an engineering manager wants to know what comes inside it. The tool is the Pulumi plugin for Claude, and its marketplace page lists the skills under "What's included". Six are named:

- `cloudformation-to-pulumi`
- `package-usage`
- `provider-upgrade`
- `pulumi-arm-to-pulumi`
- `pulumi-automation-api`
- `pulumi-best-practices`

Each skill has a description that says what job it handles and when it applies. Two of them move existing definitions into Pulumi, from AWS CloudFormation and from Azure ARM or Bicep. One tracks package versions across stacks, and another upgrades providers. The last two cover running Pulumi programmatically and writing, reviewing or debugging Pulumi TypeScript/Python programs. The manager can match these six names against the tasks his team has planned.